`Archive` sits beside `New` and `Update` on `client.Beta.Agents` in the Anthropic Go SDK, and it archives a Claude Managed Agents agent. This beta-namespace method accepts three arguments in order: the context, the agent ID, and `anthropic.BetaAgentArchiveParams{}`. It returns a result together with an error. Code that cares only about success drops the result into the blank identifier and inspects the error.

```go
_, err = client.Beta.Agents.Archive(ctx, agent.ID, anthropic.BetaAgentArchiveParams{})
if err != nil {
    panic(err)
}
```